**Why an npm plugin's install scripts do not run in Claude Code**

Plugin authors who ship a Claude Code plugin as an npm package should not count on the package's install scripts being executed. Claude Code 2.1.275, released September 17, 2026, stopped those scripts from running for plugins installed from an npm source, and it added integrity verification of what was fetched. The mechanism was a change in how the package is retrieved: Claude Code switched to fetching it with `npm pack --ignore-scripts`.